When cache diagnostics on the Claude API reports `previous_message_not_found`, check the request that `previous_message_id` points at. If that earlier request sent the `cache-diagnosis-2026-04-07` beta header alone, the API accepted it without storing a fingerprint. As of September 9, 2026, a fingerprint is kept only for requests that include the `diagnostics` object. The fix is to send that object on each turn of the conversation, including the first, which uses `"previous_message_id": null`.